**I set a `/goal` in Claude Code and then it kicked off a really long background job. Will the session just sit there until I come back to my desk?**

Not since version 2.1.236. Before that release, an idle session whose goal was parked behind long-running background work waited for you to return. Claude Code 2.1.236 changed `/goal` so that such a session checks in on its own. The first check-in comes after 30 minutes, and the changelog gives the later intervals as 1h and then 2h. This applies to a session that is idle and whose goal is held up by the background work.